**Anthropic's 11 open-source Cowork plugins compared**

When Anthropic added plugin support to Cowork, it open-sourced 11 plugins that its own team had built and used. Each plugin is a bundle that tailors Claude to a kind of work. The table gives each name with the tasks Anthropic lists for it.

| Plugin | What it does |
|---|---|
| Productivity | Manages tasks, calendars, daily workflows, and personal context |
| Enterprise search | Finds information across a company's tools and docs |
| Plugin Create/Customize | Creates and customizes new plugins from scratch |
| Sales | Researches prospects, preps deals, and follows the user's sales process |
| Finance | Analyzes financials, builds models, and tracks key metrics |
| Data | Queries, visualizes, and interprets datasets |
| Legal | Reviews documents, flags risks, and tracks compliance |
| Marketing | Drafts content, plans campaigns, and manages launches |
| Customer support | Triages issues, drafts responses, and surfaces solutions |
| Product management | Writes specs, prioritizes roadmaps, and tracks progress |
| Biology research | Searches literature, analyzes results, and plans experiments |

Several entries share a verb and differ in its object. Three plugins track something: Finance tracks key metrics, Legal tracks compliance, and Product management tracks progress. Two plugins draft: Marketing drafts content, and Customer support drafts responses. Two plan: Marketing plans campaigns, and Biology research plans experiments. Two analyze: Finance works on financials, and Biology research works on results.

Plugin Create/Customize differs from the other ten in that its output is another plugin.